Half of Dana's analytics team works on Macs and half on Windows laptops. She wants everyone's Claude Code on Amazon Bedrock to run identical model versions, and so far she has been reminding people in chat which one to pick.

Model pinning replaces the reminders. She sets the `ANTHROPIC_DEFAULT_*_MODEL` environment variables, one per model family, to specific Amazon Bedrock model IDs. In Bash or Zsh:

```bash
export ANTHROPIC_DEFAULT_OPUS_MODEL='us.anthropic.claude-opus-4-8'
export ANTHROPIC_DEFAULT_SONNET_MODEL='us.anthropic.claude-sonnet-4-6'
export ANTHROPIC_DEFAULT_HAIKU_MODEL='us.anthropic.claude-haiku-4-5-20251001-v1:0'
```

In PowerShell:

```powershell
$env:ANTHROPIC_DEFAULT_OPUS_MODEL = "us.anthropic.claude-opus-4-8"
$env:ANTHROPIC_DEFAULT_SONNET_MODEL = "us.anthropic.claude-sonnet-4-6"
$env:ANTHROPIC_DEFAULT_HAIKU_MODEL = "us.anthropic.claude-haiku-4-5-20251001-v1:0"
```

Each model alias, the short name for a family such as `opus` or `sonnet`, then points to the version she pinned. The `us.` at the front of these IDs is a cross-region inference profile prefix, which Dana adjusts if her account uses a different region prefix or application inference profiles.